`read:compliance_user_data`, not `read:compliance_org_data`, is the scope that a Compliance Access Key needs to list people through Claude's Compliance API. It grants reads of an organization's users and of group members. The organization scope returns metadata such as names, types, roles, and groups, and it leaves out both user listings and group membership. A key that holds only `read:compliance_org_data` can therefore see that a group exists but cannot list who is in it.